**I'm fairly new to this. When someone taps a link in our Zoom Virtual Agent chat, should it stay in our app or jump out to the browser?**

It depends on the link. The Zoom plugin, a partner-built Claude plugin in the anthropics/knowledge-work-plugins repository, covers this in its virtual-agent skill under a scenario called URL navigation governance, which concerns controlling where links open.

Trusted links should open inside the app, according to the skill. External links go to the system browser when policy requires it, so that step is conditional and doesn't apply to every external link automatically. The skill also names two cases to handle explicitly: links marked `target="_blank"` and calls to `window.open`. Write deliberate handling for both of them.